**Q: I've used `prompt-audit` before. Should I expect `/claude-api cost-optimize` to work the same way?**

Expect more conversation. Unlike the `prompt-audit` subcommand, which audits only prompts, skills, and tool descriptions, the Claude API cost-optimization workflow is interactive by design and isn't expected to complete the audit in one shot.

Two situations bring it back to you. One is missing context for a lever (a possible cost change): if the repository has no eval, for example, it asks what outcome check you can provide. The other is a step that would spend real money, such as a paid baseline run, which needs your approval first. In both cases it works through the matter with you and doesn't assume an answer.